**`userConfig` with `sensitive: true` for plugin credentials**

A `userConfig` entry in `plugin.json` with `sensitive: true` is how a plugin for the Claude plugin directory asks for a credential. The plugin then refers to the value this way:

```text
${user_config.KEY}
```

Real credentials must stay out of every file, documentation and examples included, because validation in the developer portal blocks them. A credential found in an MCP server's headers is reported under the title **Secret in MCP headers**.